Scouts at a football club spend hours in one conversation with an analytics agent. To keep it delegating across match data, the developer attaches the complete thorough-mode briefing to every turn.

Anthropic's orchestration mode example on the Claude API (a session-level switch for parallel subagents) sends far less. The full `MODE_ENTER` announcement goes out a single time, when the mode turns on. Afterward, only a one-line refresher is re-sent, and only after several user turns. In Python:

```python
TURNS_BETWEEN_REFRESHERS = 10
MODE_REFRESH = "Orchestration mode is still on. Use the Workflow tool; see its standing consent section."
```

The refresher can be this short because the detailed rules live in the Workflow tool's description. The scouting agent can brief once and nudge at that interval. Both reminders are mid-conversation system messages, which require a supporting model and platform.